**Decision guide: choosing how to call a Claude Code subagent**

A subagent is a specialized assistant in Claude Code with its own system prompt and tool access. The right way to involve one depends on how much of the decision you want to keep.

**You want Claude to choose.** Rely on automatic delegation. Claude weighs how your request describes the task, each subagent's `description` field, and the current context. Adding wording such as "use proactively" to a description encourages Claude to delegate.

**You have a preference but will let Claude judge.** Name the subagent in ordinary language: "Have the code-reviewer subagent look at my recent changes". No syntax is involved. Claude typically delegates, though the decision remains Claude's.

**You want that subagent for a single task.** Use an @-mention by typing `@` and picking it from the typeahead, the way you pick a file:

```text
@"code-reviewer (agent)" look at the auth changes
```

Claude receives your whole message and composes the subagent's task prompt from it.

**You want the entire session to be that subagent.** Launch with `claude --agent code-reviewer`. The main thread adopts the subagent's model and tool restrictions, and `@<name>` in the startup header confirms which agent is active. A built-in subagent such as `Explore` can be passed as well.

**You want it as the default for sessions in a project.** Set `{"agent": "code-reviewer"}` in `.claude/settings.json`. Passing `--agent` on the command line overrides that setting.